**Which fields to send when editing a Claude Tag Bundle Domain**

Three fields, `ports`, `methods`, and `path_patterns`, have to accompany any change of `action` on a Claude Tag Bundle Domain, which is a Bundle's entry for allowing or blocking requests. Apart from that requirement, an edit can be partial: omitted fields stay as they were, including those nested inside `match`. The edit does not give the Bundle Domain a new identifier. These rules belong to the Update Bundle Domain endpoint of Anthropic's beta Organization API, which is reached at this path:

```
POST /v1/organizations/claude_tag/bundles/{bundle_id}/domains/{domain_id}
```